**`passthrough` profiles and the features a limited organization loses**

`passthrough` is the only `access_type` that an organization limited to billing customers can bill. Anthropic sets that limit on some organizations using Linked billing (Claude Platform OAuth, beta), requiring each model request to bill a linked user profile, the record for a customer. A request that bills a profile with the `application` access type gets `linked_billing_required` from the Claude API. The limit also removes access to anything unable to bill a customer, such as Message Batches, Claude Managed Agents, and billable code execution.